**Q: Is there an easy way to think about how Fable, Opus and Sonnet differ, and where the effort setting fits in?**

Lydia Hallie of the Claude Code team offers an analogy in her July 7, 2026 article "Choosing a Claude model and effort level in Claude Code." Fable is a specialist who has seen problems almost no one else has, Opus is the expert, and Sonnet is a really good generalist. The effort level decides how much time any of them spends on your task.

She stresses that no combination is universally better. The model setting is roughly how capable Claude is, and the effort setting is roughly how thorough it is. Most real tasks, she writes, need some of both.